**Conditional tabs in the Claude for Government tenant admin portal**

Billing is an example of a tab in the Claude for Government tenant admin portal that is not always shown. Certain tabs are listed in the portal's navigation only when they are available to the tenant in question, so a tenant administrator's navigation reflects what that tenant has access to.